Regional endpoints of Claude Models on Google Cloud (Google managed) don't serve Claude Opus 5.6. This matters to code migrating from Claude Opus 4.6, Claude Opus 4.5 or Claude Opus 4.1. Along with changing the model ID to `claude-opus-5-6`, such code must send its requests to a global or multi-region endpoint.